**I only set the sort direction on my first Claude API list request, figuring the cursor lets me use whatever afterward. Safe?**

Don't count on it. A `page` cursor, the opaque value you copy from `next_page` or `prev_page`, is valid only with the `order` it was created with. Hold the direction constant through the entire walk:

```
first request:  order=desc
later requests: order=desc&page=<next_page value>
```

The `order` query parameter accepts `asc` or `desc`, and it applies only on list endpoints that support sorting. When you need the opposite direction, drop the cursor you have and begin again from the first page with the new `order`, since the old cursor doesn't carry over.